"Let's try our own encryption key on Friday and roll it back Monday if anything breaks," suggests a developer on a shipbuilder's internal weld-procedure assistant, which already answers staff questions daily.

That trial isn't possible. In a workspace with Enterprise Frontier Safeguards (EFS), in beta on Claude Platform, selecting a customer-managed key under **Encryption key** on the Claude Console's Data retention page encrypts your data with your own key, but attaching it is permanent. A key also turns off some features, so review which ones, along with the limitations of customer-managed keys, before saving.

Timing needs planning too. On a workspace that already serves traffic, like this one, the key can take up to a day to take effect after you save. The key must first be created in your key management service and registered with Anthropic. Without one, the workspace uses an Anthropic-managed key.